`pip install anthropic` adds the Anthropic Python SDK, listed on PyPI as `anthropic`. After importing it, `anthropic.Anthropic()` constructs a client, and `client.messages.create` sends a request to the Messages API on Claude Platform. The example passes the model ID for Claude Opus 5.6, a `max_tokens` of 1024, and one user message. The reply is read from `message.content`.

```bash
pip install anthropic
```

```python
import anthropic

client = anthropic.Anthropic()
message = client.messages.create(
    model="claude-opus-5-6",
    max_tokens=1024,
    messages=[{"role": "user", "content": "Hello, Claude"}],
)
print(message.content)
```